Sailors plan coastal passages with a chat assistant over many turns, and its developer wants a quick way to tell from the logs whether earlier turns are being reused.

With prompt caching on the Claude API, a steady multi-turn loop leaves a recognizable pattern in each response's `usage` object. A breakpoint is the `cache_control` marker up to which the prompt is cached. When caching works, each request reads everything accumulated so far and writes only what the last turn added:

| Field | Healthy value |
|---|---|
| `cache_read_input_tokens` | Large: the whole prior prefix, growing every turn |
| `cache_creation_input_tokens` | Small relative to the conversation |
| `input_tokens` | Only the tail after the last breakpoint |

The developer can print the three fields per turn and scan down the columns. Writes near the full conversation size on every request mean the pattern has broken.